**`run_subagent` return values**

`run_subagent`, the nested agent loop in Anthropic's Python orchestration mode example for the Claude API, always returns a string, from one of three exits. A call to the custom `report_findings` tool returns that tool's input as indented JSON. A `stop_reason` that is neither `tool_use` nor `pause_turn` returns the response's text blocks joined together. Using up all `MAX_SUBAGENT_TURNS` iterations returns a fixed notice.

```python
report = json.dumps(block.input, indent=2)

text = "".join(
    block.text for block in response.content if block.type == "text"
)

return "(subagent hit the turn limit before finishing)"
```